The three-statement key policy for Claude customer-managed encryption keys (CMEK) on AWS KMS is a baseline, and two adjustments to it are possible. Listing the compartment IDs of specific workspaces limits the key to those workspaces. One more statement has to be added when the policy replaces the one on a key that already protects Claude data.